A statistics tutor started an automated tune-up of her worksheet skill's summary text and asks what is happening to her test prompts while she waits. The script at work is `scripts.run_loop`, from the skill-creator skill in Anthropic's claude-plugins-official GitHub repository.

As skill-creator describes it, the script first splits the eval set, her labeled list of should-trigger and should-not-trigger queries, into 60% train and 40% held-out test. It evaluates the skill's current description by running each query 3 times to get a reliable trigger rate. It then calls Claude to propose improvements based on what failed. Each new description is re-evaluated on both the train and test portions, and the cycle iterates up to 5 times. The command skill-creator gives for the script includes `--max-iterations 5`.